**The DestVI workflow, step by step**

The DestVI workflow in the scvi-tools skill of Anthropic's bio-research plugin runs in six steps:

1. Load the spatial data.
2. Load the single-cell reference.
3. Prepare the data by subsetting both datasets to their common genes.
4. Train the CondSCVI reference model.
5. Train DestVI.
6. Get the cell type proportions.

DestVI is the scvi-tools deconvolution method, and CondSCVI (conditional scVI) is the reference model that it requires.